**Installed the Notion plugin in Claude Code. Which commands do I type?**

Once the Notion plugin for Claude Code is installed, you use it through slash commands. Its listing in the Claude marketplace gives these three as examples:

```
/notion-search
/notion-create-page
/notion-query-database
```

The first, `/notion-search`, finds content across your Notion workspace. Drafting a new document is the job of `/notion-create-page`. To pull data out of your Notion databases, run `/notion-query-database`. Commands are one of two routes, since you can also ask Claude directly to do things such as search your Notion.